**Q: My approval request asks for `billing:attribution` only, and the Offline access toggle is on. That should be enough for a Linked billing refresh token, shouldn't it?**

It isn't. In Linked billing (beta on Claude Platform), turning on **Offline access** on the app's **Permissions** tab only gives the app permission to ask for the `offline_access` scope. You still have to ask. When you send each customer to approve, request both scopes:

```
billing:attribution offline_access
```

The order of work is the Console switch first, then the request. If a pushed authorization request asks for a scope the app doesn't have, or arrives before a scope change has reached `auth.claude.com`, it's refused with `invalid_scope`.